The treasurer of a housing association needs paper copies of a dashboard for a meeting and does not want graphs cut in half or dropdown menus on the handout. Dashboards styled by the build-dashboard skill (`/build-dashboard`) from Anthropic's Data Analyst plugin, in anthropics/knowledge-work-plugins, include rules that apply when printing:

```css
@media print {
    body { background: white; }
    .dashboard-container { max-width: none; }
    .filters { display: none; }
    .chart-container { break-inside: avoid; }
    .kpi-card { border: 1px solid #dee2e6; box-shadow: none; }
}
```

On paper the body background turns white and the container loses its maximum width. Filters are hidden with `display: none`, and `break-inside: avoid` keeps charts from splitting across pages. The KPI cards that carry headline numbers trade their shadow for a `1px solid #dee2e6` border.